An immunology student suspects that the public study she wants mixes different kinds of sequencing, and she needs only one kind. She wants to see the breakdown and learn what to call the portion she needs.

Running the `groups` subcommand of `sra_geo_fetch.py`, from the nextflow-development skill in Anthropic's bio-research plugin, shows a GEO study's sample groups organized by data type and layout. This is useful for studies with mixed data types.

```bash
python scripts/sra_geo_fetch.py groups <GEO_ID>
```

Each group appears with its count, layout, GSM range and estimated size. The example output has 42 PAIRED RNA-Seq samples at 87.4 GB and 7 SINGLE samples at 4.5 GB. The command also lists the names accepted by the `--subset` option of the `download` subcommand, written as data type and layout:

```
Available groups for --subset option:
  1. "RNA-Seq:PAIRED" - 42 samples (~87.4 GB)
  2. "RNA-Seq:SINGLE" - 7 samples (~4.5 GB)
```